A marine ecologist runs a small lab at a nonprofit research institute and wonders whether a discounted AI subscription for researchers is open to her, since she isn't at a university. Her brother, who leads R&D at a biotech company, asks the same about his team.

Anthropic's Claude Team plan for scientists accepts applications from principal investigators (PIs) or equivalent at accredited universities and at nonprofit research institutes. The eligible fields are the natural sciences, mathematics, computer science, engineering, and related fields. The ecologist leads a natural-sciences lab at a nonprofit institute, so she is eligible to apply.

Her brother's case is different. For-profit companies, contract research organizations and industry R&D teams are pointed to Anthropic's Team and Enterprise plans instead, so those are the plans his team should look at.